This Ruby SDK request to the Claude Messages API holds a single user message:

```ruby
require "anthropic"

client = Anthropic::Client.new

message = client.messages.create(
  model: Anthropic::Model::CLAUDE_OPUS_5_6,
  max_tokens: 1000,
  messages: [
    {
      role: "user",
      content: "What should I search for to find the latest developments in renewable energy?"
    }
  ]
)
```

One question and one answer is enough for a first call, but it leaves several everyday techniques untouched. The code has no follow-up turn, sets no system prompt and never looks at a stop reason. Each of those gaps matches a core pattern of the Messages API: multi-turn conversations, system prompts and stop reasons.